# Glossary: the agents involved in Managed Agents web restrictions

Claude Managed Agents (beta, header `managed-agents-2026-04-01`) restricts `web_search` and `web_fetch` through per-tool domain lists on the agent toolset. Which lists apply depends on the role an agent plays, so these definitions are organized by role.

**Session's agent.** The agent that the session runs. In a multiagent session its current domain lists bind the agents listed beneath it.

**Listed agent.** An agent named in the `predefined_agents` list of `subagents`. Three sets of lists are enforced on it simultaneously: its own `allowed_domains` and `blocked_domains`, those of any agent that called it, and the current lists of the session's agent. Its own lists remain what its definition said when the session was created.

**Calling agent.** An agent that calls a listed agent. Its restrictions travel with the call, so the agent being called has to obey them too.

**Self entry.** This entry in `predefined_agents`:

```json
{"type": "self"}
```

It carries no web settings. Whatever the session's agent is currently configured with is what it follows.

**Grader.** The component that grades work in an outcome-driven session. It runs without `web_search` and `web_fetch`, and no domain list or other web tool setting changes that.

**Combination.** The way the settings of several agents resolve for one thread:

- `allowed_domains` names the only hosts a tool can reach. A host is reachable only when every applicable list covers it.
- `blocked_domains` names hosts a tool can never reach. The lists accumulate.
- `max_content_tokens` (a cap on fetched page content for `web_fetch`) and `user_location` (localization for `web_search`) are never merged; a thread uses a single value.